# VS Code additions in Claude Code 2.1.334: new look and otherwise

The Claude Code extension for VS Code has an interface called the new look, and many additions in version 2.1.334 depend on whether it is on.

| Addition | Where it applies |
|---|---|
| Remove, Edit and Send now for queued messages | New look |
| Try again button under replies that failed on a server error, overload or lost connection | New look |
| Quote and Side question for text selected in a reply | New look |
| Mermaid diagrams in replies, with Show source | New look |
| "Needs input" label in session history | New look |
| "Turn off new look…" | Command menu of the new look |
| "Open diff" link on edit and write permission cards | Chats opened from the session list, except in the new look |
| Changed-line count in the chat header and "Review Session Changes" | Listed without a look restriction |
| Ctrl+Shift+Enter (Cmd+Shift+Enter on macOS) | Listed without a look restriction |

The "Open diff" link is the one entry that excludes the new look. The "Needs input" label marks a session that the user switched away from and that is now waiting for them. The changed-line count and the "Review Session Changes" command open the files Claude edited in the session in a single diff tab. The keyboard shortcut gives the "allow more" answer of a permission prompt in places where that answer previously asked for a click.